A university lab coordinator types her .edu address into the Claude login screen, clicks "Continue with email," and refreshes her inbox. Nothing shows up.

When a Claude login email doesn't arrive, there are four things to do. She checks her spam and junk folders for messages from @mail.anthropic.com. She looks through the emails that her mail server has quarantined. She whitelists @mail.anthropic.com in her email settings. Then she tries logging in again after a few minutes.

Her address type matters as well. People with business, government or .edu email may need to contact their IT department to adjust email security settings, so she writes to the campus help desk if the four steps don't produce the message.